**SSH and WSL sessions in Claude Desktop: missing MCP servers and folders**

*Q: Since updating, my SSH sessions act odd: MCP servers gone on one host, a start error on another, a folder ignored. What changed?*

Claude Desktop v3.1623.0 (2026-10-20) made three breaking changes that match.

1. SSH sessions stopped starting MCP servers from your desktop settings on hosts whose administrator uses Claude Code's `managed-mcp.json` to allow only their own servers.
2. On macOS and Linux hosts, a session doesn't start when the host can't report a folder's real location. Start a new session from paths with no symbolic links.
3. WSL sessions, and SSH sessions on macOS and Linux hosts, stop using an added folder whose saved path is relative, starts with `//`, or starts or ends with a space. This happens at the next start, and the folder stays listed.